**I just started using Claude Code, and it reads my files without asking but stops me every time it wants to edit one. Is that a bug?**

That is the expected behavior in Manual mode, the permission mode named `default`. Claude Code treats tool types differently. Read-only tools, such as file reads and Grep, need no approval as long as they stay within your working directory and any additional directories. File modifications, meaning edits and writes, do need your approval. There are exceptions on the editing side: files such as Claude Code's own plan files and auto memory files can be changed without a prompt. Other permission modes change which of these actions ask you.